# Design note: nightly page summaries with web fetch

**Goal.** Summarize a fixed list of webpages each night with citations, using Claude's web fetch tool, which retrieves full content from URLs. Each URL is placed in a user message so that it can be fetched.

**Decision.** Submit the work through the Message Batches API with a `web_fetch` tool in each request.

**Pricing.** Batch requests can include web fetch, and its calls have the same pricing as in ordinary Messages API requests. On the Claude API, the tool itself adds nothing to the bill. Spending comes from standard token costs for the fetched content that becomes part of the context.

**Alternative considered: Managed Agents.** Setup is short there, since web fetch belongs to the agent toolset and is active by default after the toolset is added. The toolset's `web_fetch` entry accepts `max_content_tokens` and domain lists, although the domains cannot include paths. Three settings are missing: `max_uses`, `citations` and `cache_control`. The summaries depend on the `citations` setting, which rules this option out.

**Model and tool version.** Every model supports web fetch, so the tool does not constrain model choice for a basic fetch. Version choice affects two things:

- Dynamic filtering, where code trims fetched content before it reaches the context window, comes with `web_fetch_20260209` and later. It works with Claude 4.6 and later models and Claude Mythos Preview.
- Web fetch is eligible for zero data retention (ZDR), subject to restrictions for Covered Models. The versions with dynamic filtering are, by default, ineligible for Legacy ZDR or EFS ZDR. Setting `"allowed_callers": ["direct"]` on the tool disables the filtering.

This job starts with `web_fetch_20250910`, the basic fetch version.